Eleven listed types describe the ways a Claude Tag Bundle credential authenticates, and a response may still carry a type outside that list. Three of the eleven are `BetaClaudeTagBundleCredentialBearerAuth`, `BetaClaudeTagBundleCredentialBasicAuth` and `BetaClaudeTagBundleCredentialAnthropicOIDCAuth`. In the beta organization API from Anthropic, the type that covers these alternatives is `BetaClaudeTagBundleCredentialAuth`.